**Where exactly do I click to make a key for calling Claude?**

You want a Developer API key, the secret that lets code call the Claude API. The steps in the Claude Console are these:

1. Go to platform.claude.com and sign in, or create an account if you have none.
2. Open the API keys page at `platform.claude.com/keys/api-keys`.
3. Click **Create key**.
4. If the dialog begins by offering other ways to connect, click **Somewhere else** to continue.

After that you name the key and choose its settings. Copy the key when it appears, because the Console displays it in full a single time.